**Our authorization server has its token URL on a separate internal hostname. Can I paste that into Token endpoint for an MCP tunnel connector?**

Not if it's on a different origin from your **Authorization endpoint**. In a Tunnel OAuth configuration for Claude Enterprise, the **Token endpoint** field in claude.ai accepts only two kinds of URL: one under `tunnel.anthropic.com`, or one on the same origin as **Authorization endpoint**. Anything else is rejected. For an internal token endpoint that Claude can't reach, route the authorization server through the tunnel and, with an Owner, put that route's tunnel hostname in **Token endpoint**. Members have to connect again afterward.